The top-level `cacheControl:` argument of `$client->messages->create(...)` in the Anthropic PHP SDK handles prompt cache placement automatically. It puts the cache marker on the last cacheable block of the request. This named argument exists in addition to the block-level key, where a developer writes `'cacheControl' => ['type' => 'ephemeral']` by hand on a chosen block such as the last system text block.